**Should my agent's sandbox refresh the customer's OAuth token itself?**

*I run an agent in a sandbox for each customer through Linked billing. Access tokens last an hour at most, so I figured I'd drop the refresh token in there too and let the sandbox renew. Fine?*

No. With Linked billing, part of the Claude Platform OAuth beta, each linked customer has an OAuth access token that can bill only that customer, and that access token is the only one of the pair the sandbox should hold. The refresh token never goes in.

Keep refreshing in your back end. It exchanges the refresh token for a new pair, then sends each new access token to the sandbox that works for that customer.